**`project_file` and `project_doc`: the two attachment shapes**

`project_file` and `project_doc` are the only two shapes that a project attachment takes in the Claude Compliance API, whose project endpoints are available only to Claude Enterprise organizations. Each entry returned by List project attachments carries one of these values in its `type` field. The value decides where the content lives: Download file content serves a `project_file`, and Get project document content serves a `project_doc`. Any consumer that walks the attachment list has to branch on `type` and call the matching endpoint entry by entry.